**Acting on a request from someone who has left the organization**

Once a person stops being a member of a Claude Enterprise organization, their request for a higher spend limit can be neither approved nor denied through the API. Either attempt returns 404, the same status given for a request ID that the organization doesn't have. A script seeing 404 should therefore consider both causes. The behavior belongs to the `/approve` and `/deny` actions on `spend_limit_increase_requests` in the Claude Enterprise Admin API (public beta, Enterprise plans with usage credits on).